**We automate all our deployments, and I'd like nobody pasting tokens out of a console. Can a Claude Platform MCP tunnel provision its own credentials?**

Use programmatic access, also called the programmatic flow. The setup component, a `setup` binary shipped in the `mcp-proxy` image, authenticates to the Tunnels API through Workload Identity Federation. It fetches the tunnel token that authenticates the outbound connection, generates a certificate authority (CA) and a server certificate locally, and registers the CA with Anthropic. No long-lived secret is copied by hand.

There is one prerequisite: a federation rule with the `workspace:manage_tunnels` scope. MCP tunnels on Claude Platform are in research preview, so you also need to have requested access to the feature.